A pharmacist who invests for the long term is considering an Indonesian company. Before buying, she wants to read its accounts, check its ratios and learn whether a dividend or a new share offering is coming up. The Invezgo connector for Claude groups this material under fundamentals. According to its marketplace listing, it provides financial statements, key statistics and ratios, company profiles, a corporate action calendar, disclosures from the Indonesia Stock Exchange (IDX) and news. The calendar covers dividends, rights issues and stock splits, which answers her question about upcoming events. She asks Claude for each item in plain English or Bahasa Indonesia, and the listing says answers are backed by real market data. To connect, she signs in with OAuth using an Invezgo account on an active ADVANCE, PRIME, MAX or ELITE plan.